Booking a meeting room can take Claude several steps in an office assistant: check calendars, find a room, reserve it. The developer hard-coded three request rounds, which breaks whenever a booking takes a different number.

The canonical pattern for client-executed tools in the Claude API is a `while` loop keyed on `stop_reason`. In pseudocode:

```
send request: tools array + user message
while stop_reason == "tool_use":
    run the tool for each tool_use block
    format the outputs as tool_result blocks
    send request: original messages
                + assistant's response
                + user message with the tool_result blocks
```

A response may hold one or more `tool_use` blocks, so each pass runs all of them. The follow-up request needs all three parts shown, and the results travel in a user message.